Spend limit notifications in Claude Enterprise are alerts about spending that is approaching a configured threshold. They cover both individual users and the organization as a whole. Notifications are one of several ways to track usage and spend on an Enterprise plan, alongside the Organization settings > Usage page and, on sales-assisted plans, monthly invoices.